**Q: Don't we have to switch on Developer Mode across the fleet to install an MSIX that isn't from the Store? Security won't like that for our Claude for Government deployment.**

No, Windows Developer Mode is not required for Claude Desktop. What the `.msix` package needs is a Windows policy that lets trusted app packages install from outside the Microsoft Store. Check whether your security baseline configures the setting named **Allow all trusted apps to install**, which corresponds to this policy:

```
ApplicationManagement/AllowAllTrustedApps
```

If the baseline configures it, set it to enabled before you push Claude Desktop to your Windows devices. Developer Mode can stay off.